# Questions and answers: scan-plugins verdicts

**What is a verdict?**
It is the JSON answer that the `scan-plugins` GitHub Action, from `anthropics/claude-plugins-community`, obtains when Claude reviews an external plugin marketplace entry against a policy prompt.

**Where do the full verdicts appear?**
They are in the `scanned` output, a JSON array. Every verdict carries six fields: `name`, `passes`, `summary`, `violations`, `may_make_external_network_calls` and `may_download_additional_software`.

**Is there a shorter list of the plugins that were rejected?**
Yes. The `failed` output is also a JSON array, but it holds only the names of plugins whose verdict was `passes:false`.

**Which output summarizes the run in one word?**
That is `result`. Its possible values are `pass`, `fail` and `skipped`.

**Could a plugin's text manipulate the review?**
The README's isolation note sets an upper bound on this. The reviewing model, `claude-opus-4-8` unless the `model` input says otherwise, is called with no tools. The README therefore holds that the most a plugin's text can do is alter the verdict on that same plugin.

**What restrains a plugin from changing its own verdict?**
The README names three limits. One is the policy prompt. Another is a strict check on the shape of the model's answer: a response that isn't exactly a verdict causes the entry to be listed as "not assessed". The last is human review.